Each time Adaeze changes her forecast tool for Claude for Desktop, she runs the compiler and then types a second command to reset permissions on the output file. She forgets the second step about once a week.

Her tool is a TypeScript Model Context Protocol (MCP) server, and the `package.json` from the MCP weather server quickstart (Node.js 24 or higher, TypeScript MCP SDK 2.0.0 or higher) joins both steps in one script:

```json
{
  "type": "module",
  "bin": {
    "weather": "./build/index.js"
  },
  "scripts": {
    "build": "tsc && node -e \"require('fs').chmodSync('build/index.js', '755')\""
  },
  "files": ["build"]
}
```

The `build` script compiles with `tsc` and then sets mode 755 on `build/index.js`. She should also copy the other three settings: `"type": "module"`, a `bin` entry that maps `weather` to `./build/index.js`, and a `files` list containing `build`.